# Comparing the Three Commands in StoreConnect Agent Skills

The StoreConnect Agent Skills plugin in the Claude marketplace has three slash commands for working with StoreConnect storefronts. Each one acts on a single target, and each one names a companion skill to load for the rules behind that action.

| Command | Target | What it does | Skill it points to |
|---|---|---|---|
| `/sc-auth` | One store | Signs in and confirms the store, environment and signed-in identity | `storeconnect-platform`, for platform and tool-selection rules |
| `/sc-publish` | One staged change | Review, explicit human approval, submit, then verify live | `storeconnect-sync-deploy`, for deployment planning and cache rules |
| `/sc-theme-review` | One theme path, template or page URL | Audits it and returns ranked, verified findings | `storeconnect-theme-review`, for the check catalog and severity rubric |

The commands differ in what they produce. Running `/sc-auth` establishes where the user is signed in and as whom. The result of `/sc-publish` is a published change, and a person has to approve it explicitly before the submit step. With `/sc-theme-review`, the output is a set of findings.

Theme auditing is also available through an agent, `sc-theme-reviewer`, and the two routes share a skill. The command refers to `storeconnect-theme-review` for its checks and severity levels, and the agent follows that same skill. They differ in their described scope and setting. The command takes one path, template or URL. The agent audits a storefront or a theme, runs in a separate context, is read-only, verifies its findings against source and changes nothing.